Tomasz, an amateur astronomer, has been sketching ellipses on graph paper, one per orbit shape, trying to see why a planet can't go fast the whole time. Each sketch freezes one case, and the comparison gets lost between the pages.

Claude can answer in chat with an inline visual, a graphic built into its reply, and such visuals can include controls that the user manipulates, such as sliders and things to drag. For a student's question about why a planet speeds up near the sun, Claude built three linked views of the same mechanism tied to one slider, so the trade-off ran in all three at once. Dragging the slider showed the answer: the energy bar pinned the total, so speed and distance traded against each other.

Tomasz can ask for the same kind of response by requesting an "interactive, dynamic visualization" of the question he is stuck on.